Workload Identity Federation (WIF) with Kubernetes lets workloads in self-managed Kubernetes clusters authenticate to the Claude API. The credential it relies on is the projected service account token, which is native to the cluster. WIF is the Claude Platform feature that accepts short-lived identity tokens from a developer's own identity provider. The Kubernetes setup fits a cluster that does not run SPIRE, the open-source reference implementation of the SPIFFE workload identity standard, and whose operators want to use the cluster's own tokens.